Choosing how long an organization's Claude data is kept

An organization that wants to set its own timeline for retaining its Claude data can do so as a customer of the Enterprise plan, one of Anthropic's commercial offerings. The capability is called custom retention timelines, and it applies to the organization's data. It differs from an individual user deleting a chat on a Team or Enterprise plan, which takes that chat out of the user's visible history.